Tomás administers claude.ai for a logistics company. A developer reported 403 errors from a tool that uses a Claude Console API key inside a Claude Code session, so Tomás turned on the claude.ai setting that allows API keys from other organizations. The errors continued.

His company's sessions connect through the self-hosted Agent Proxy, an HTTPS proxy for runners and sessions, and that claude.ai setting has no effect on sessions behind it. The proxy has its own list, read from an environment variable at startup.

Tomás needs to put the organization's full ID (UUID) in `SELF_HOSTED_AGENT_PROXY_EXTRA_ALLOWED_ORG_IDS` on each copy of the proxy, then restart. He should add only organizations under his control, since any session behind the proxy can send data to a listed organization. A few calls may still fail and must run outside the session.